**Two credentials for the same MCP server in one vault**

One vault cannot hold two active credentials that point at the same MCP server URL, and it cannot hold two active environment-variable credentials under the same secret name. Claude Managed Agents (beta) answers such an attempt with status 409. A vault is the platform's credential store, and each credential in it has a unique key. The field that acts as that key depends on the credential type: MCP credentials use `mcp_server_url`, while environment-variable credentials use `secret_name`.